Changing a shortcut in Claude Code agent view is a matter of finding the context that holds its action. For the key that sends the dispatch prompt to an external editor, `Ctrl+G`, the binding is `chat:externalEditor`, and it lives in the `Chat` context. For other agent view shortcuts, look for an action in the `Agents` context; those that have one follow your configuration. Both kinds of binding are read from your `keybindings.json`. Agent view is in research preview, and its shortcuts may change as it evolves.